**Q: Drafting a permissions table for MCP tunnels in the Claude Console. Who can do what?**

For MCP tunnels on Claude Platform (research preview), the split is:

- **Admin role in the organization:** create and archive tunnels, rotate the tunnel token, and manage certificates.
- **Developer role:** view the **MCP tunnels** page and tunnel details, with no ability to change them.

Add a separate row for permission to manage federation rules. During tunnel creation, the **Set up programmatic access** toggle appears only if your role can manage those rules, and it is off by default. Otherwise the Console shows a notice where the toggle would be, and the tunnel stack uses the manual flow, in which you fetch the token and register a CA certificate yourself. The remaining creation steps are the same in both cases.